**Writing an on-call runbook. What's the ordered procedure when a stream from `claude-opus-4-8` is cut off by a timeout?**

`claude-opus-4-8` falls under the procedure for Claude 4.6 and later models, which has three steps:

1. **Capture.** Keep all content that the Messages API stream delivered successfully before the error.
2. **Construct.** Build a new API request with a user message that contains the captured content plus an instruction to continue from that point.
3. **Resume.** Stream the new request to receive the remainder of the response.

Add a branch at the top of the runbook: if the request used structured outputs or strict tools, none of these steps apply. In that case the partial output is discarded and the request is sent again.